**Why don't I see everything my subagents do in `ant beta:sessions connect`?**

*I run a multiagent Managed Agents session with a coordinator. Messages to and from subagents appear, but their own threads don't.*

That is how the terminal view works. In a multiagent session it follows the primary thread only, and the primary thread includes the messages exchanged between the coordinator and its subagents, which is what you're seeing.

For the remaining threads, have the `ant` CLI open the browser viewer by adding `--web`:

```sh
ant beta:sessions connect sesn_011CZkZAtmR3yMPDzynEDxu7 --web
```

The browser viewer follows every thread of the session, not just the primary one.